`CLAUDE_CODE_OVERLOADED_RETRY_MAX_DELAY_MS` had its maximum raised in Claude Code 2.1.323 (November 12, 2026). The highest value for this environment variable had been 64000, and the release changed it to 300000. Setting it to the new maximum looks like this:

```bash
export CLAUDE_CODE_OVERLOADED_RETRY_MAX_DELAY_MS=300000
```

The `claude --version` command reports whether the installed version is recent enough for that value.